The `Tool` interface of the Model Context Protocol (MCP), schema version 2026-07-28, has eight fields. Two are required: `name`, a string, and `inputSchema`, a JSON Schema object. The other six, marked with `?`, are optional: `title`, `description`, `icons`, `outputSchema`, `annotations` and `_meta`.

```ts
interface Tool {
  icons?: Icon[];
  name: string;
  title?: string;
  description?: string;
  inputSchema: { $schema?: string; type: "object"; [key: string]: unknown };
  outputSchema?: { $schema?: string; [key: string]: unknown };
  annotations?: ToolAnnotations;
  _meta?: MetaObject;
}
```